**Q: I've built several tool loops on the Claude API, and I want to add thinking to one. Does the combination work, and what should I review first?**

It works: thinking operates within a Claude tool-use loop, the back-and-forth in which the model calls tools and your code returns results. The combination has its own rules, and they fall into four areas. First, which blocks your code sends back to the API. Second, how changes made during a turn are handled. Third, how tool choice relates to thinking. Fourth, where in the exchange thinking appears. Go through your existing loop against each of those four. Claude Platform's Thinking with tool use reference page spells out the rules for all of them.